Jun pushes small follow-up commits often and can't tell why some pushes keep the earlier risk rating while others start a fresh billed run. The rating comes from a classifier in Claude Approvals (public beta, Team and Enterprise plans), a question about the pull request whose answer a rule can read.

A push that changes the diff can start a run, but an earlier answer can still count in two situations. One is the set of cases listed under `reuse`, the policy key that says what continues to count after a push. The other is a push that changes only covered files whose rules don't name the classifier.

Commit messages are a separate trigger. After a run that read the commit messages, any push from Jun can start another run.